# FAQ: Claude Managed Agents on Amazon Bedrock, Claude Platform on AWS and Google Cloud

Besides the Claude API, Claude Managed Agents is in beta on Amazon Bedrock, Claude Platform on AWS, and Claude Models on Google Cloud (Anthropic managed). In these answers, a cloud environment is a sandbox that Anthropic runs, and a self-hosted sandbox is one where your own worker program carries out the agent's bash and file tool calls.

**Are Amazon Bedrock and Claude Platform on AWS the same arrangement?**
No. Through Amazon Bedrock, AWS is the operator of the service. Through Claude Platform on AWS, Anthropic is.

**Where do the built-in tools run on Amazon Bedrock?**
They run in your own AWS account or on your own machine. AWS's documentation describes the setup.

**Who runs the service on Claude Models on Google Cloud (Anthropic managed)?**
Anthropic does, as it does on Claude Platform on AWS.

**Does my worker need an environment key on those two platforms?**
It does not. A self-hosted worker on Claude Platform on AWS or Claude Models on Google Cloud (Anthropic managed) authenticates with the platform's credentials instead.

**Can I run a prebuilt worker on Google Cloud?**
Not on Claude Models on Google Cloud (Anthropic managed). There you write the worker yourself.

**Can I reach a private MCP server through an MCP tunnel?**
Only on the Claude API. Tunnels are absent from Claude Platform on AWS and Claude Models on Google Cloud (Anthropic managed), and changing between a cloud environment and a self-hosted sandbox makes no difference. On the Claude API they work with either option, but they are in research preview and need an access request.